**Q: Claude in Excel says "Connection refused." We go through our company's LiteLLM gateway. What now?**

That message, or any network error, means your machine can't reach the address the add-in is calling. When the Claude for M365 add-ins (Excel, PowerPoint, Word, Outlook) connect through a third-party platform, that address is either your LLM gateway's URL or the cloud endpoint for Amazon Bedrock, Vertex AI, or Microsoft Foundry. Check four things:

1. The URL is correct.
2. The service behind it is running.
3. No firewall or VPN restriction blocks the connection.
4. Every domain on the add-in's network allowlist is allowed on your network.

In your case, start with the gateway URL and confirm with IT that LiteLLM is up.